The office manager of a small dental group is about to email an offer to a new hygienist and asks whether any other paperwork has to go with it. According to the hiring-review skill in Anthropic's employment-legal plugin, published in the anthropics/claude-for-legal repository on GitHub, some jurisdictions require specific notices at offer or at hire. Its examples are notices under wage-notice statutes and sick-leave notices.

Because the requirement exists only in some jurisdictions, the skill tells Claude to research two things for the place where the hygienist will work: what is currently required, and whether a template exists. Claude is to cite primary sources and verify that they are current. The skill also names a missing required notice among the things that could go wrong with an offer, and the result is a draft for attorney review.